**Q: I inherited an MCP server whose elicitation schema has both `enum` and `enumNames`. What is that second array?**

It is the legacy way to give display names to a single-select enum. The values go in `enum`, and their titles go in `enumNames`:

```json
{
  "type": "string",
  "enum": ["#FF0000", "#00FF00", "#0000FF"],
  "enumNames": ["Red", "Green", "Blue"],
  "default": "#00FF00"
}
```

Here the hex codes are the values, the color words are the labels, and `default` holds a value from `enum`. The `enumNames` property is non-standard, so SEP-1330 (a Final MCP proposal created 2025-08-11) marked it as legacy while still supporting it, and recommends `TitledSingleSelectEnumSchema` instead. That proposal is a historical record, and the current MCP specification governs.